**Q: An old job record gives one total for hours. I expect the Claude for Manufacturing quote-build skill just rescales that to the new quantity, yes?**

A: No. The quote-build skill carries setup and run hours separately at every rung of its hours ladder, the ranked list of sources for hours. A source that gives only a lumped total has an unknown split between setup and run. The skill says so, and it never re-amortizes that total across a different quantity. For the quantity-break arithmetic it uses the highest rung that does carry a split. The lumped figure is still shown beside that result, at the quantity it came from.